**When did Claude Dashboards and Claude Motion come out, and are they finished products?**

Anthropic announced both in the Claude changelog on October 8, 2026, and at that point they were available in beta. The entry filed them as a feature under Artifacts. Claude Dashboards builds a dashboard that stays current with your data, and Claude Motion produces an animated explainer built as code you can edit. The beta's reach differed between the two: Dashboards was offered on paid plans, and Motion on Team and Enterprise plans.